After a Claude for Government organization gets more seats, some users may still have no seat and no model access. The reason is that extra seats automatically seat only members of a directory group mapped to a seat tier. Seatless users outside any mapped group stay as they are until a tier is chosen for them, either by an organization owner or by a tenant administrator working from the organization's admin view. The status these users hold in the meantime is **Unassigned**.